**Timeline: a Zoom Meeting SDK bot on Linux, from start to meeting**

The Linux Meeting SDK guide in the Zoom plugin for Claude orders an application's work as InitSDK, AuthSDK, JoinMeeting and raw data subscription. Callbacks connect the middle stages.

**First, initialization.** The code includes `zoom_sdk.h`, declares `USING_ZOOM_SDK_NAMESPACE`, fills an `InitParam` and passes it to `InitSDK`. The returned `SDKError` is compared with `SDKERR_SUCCESS`.

```cpp
SDKError err(SDKERR_SUCCESS);
InitParam initParam;
initParam.strWebDomain = "https://zoom.us";
initParam.strSupportUrl = "https://zoom.us";
initParam.emLanguageID = LANGUAGE_English;
initParam.enableLogByDefault = true;
initParam.enableGenerateDump = true;
err = InitSDK(initParam);
```

**Second, authentication.** With `auth_service_interface.h` included, the code creates an `IAuthService`, attaches a listener and submits the JWT.

```cpp
CreateAuthService(&m_pAuthService);
m_pAuthService->SetEvent(
    new AuthServiceEventListener(&OnAuthenticationComplete)
);
AuthContext param;
param.jwt_token = token.c_str();
m_pAuthService->SDKAuth(param);
```

The guide's workflow calls the signal for this stage the OnAuthComplete callback. In the example code, the function passed to the listener is `OnAuthenticationComplete`, and on successful authentication it calls `JoinMeeting()`.

**Third, joining.** `JoinMeeting()` relies on `meeting_service_interface.h`. It calls `CreateMeetingService` and `CreateSettingService`, then registers a `MeetingServiceEventListener` built from three callbacks, `onMeetingJoined`, `onMeetingEnds` and `onInMeeting`. After that it prepares its join parameters and calls `Join(joinParam)` on the `IMeetingService`. The workflow pairs this stage with the onInMeeting callback.

**Fourth, raw data.** Once the application has joined, it subscribes to raw data, the last step of the workflow.